**List the ways a deployment can end up archived, please. I want my handler's comments to be accurate.**

In Claude Managed Agents (webhooks in beta), `deployment.archived` fires when you archive the deployment directly or when the agent it uses is archived.

Deleting the agent is a different path, and the result depends on whether the deployment has a schedule. A scheduled deployment gets archived at its next scheduled run, so there can be a gap between the agent's deletion and the archival. A deployment without a schedule is not archived automatically at all. Your handler shouldn't wait for `deployment.archived` in that last case. If you want such a deployment archived after its agent is deleted, archive it yourself.